**I'm on a Pro plan with a Windows laptop. Is the browser inside Claude Cowork only for Mac or only for companies?**

Neither. The built-in browser in Claude Cowork is for Claude Desktop on macOS, Windows and Linux, with Linux in beta. It covers Pro, Max and Team plans, plus Enterprise plans where an owner has enabled it, so a Pro plan on Windows qualifies. Anthropic described the launch as a gradual rollout, which means two eligible people may not get the feature on the same day. If it hasn't appeared in your desktop app yet, check back in a few days.